To stop new Claude Managed Agents (beta) sessions from referencing an environment while letting existing sessions carry on, archive the environment. The step can't be reversed: the environment becomes read-only, and because there is no way to unarchive it, that state is final. The request is `POST /v1/environments/{environment_id}/archive`, and the operation's name is ArchiveEnvironment.